A quality engineer at a machining plant worries that an AI tool will clean up her part numbers without asking, and that the suggested change will be buried in a chat her supervisor never reads. She wants pending changes visible on the report she takes into the meeting.

The Claude for Manufacturing plugin handles this with the proposal block, a component defined in its shared house style, `shared/artifact-style.md`. The proposal block is for anything awaiting a yes. When a skill proposes a correction that it will not apply without approval, the proposal is visible on the artifact, meaning the HTML page the skill produces, as well as in chat. This matches the plugin's general rule that every skill that would change something pauses first. Her supervisor can read the pending correction on the page itself.